**When a jacket leaves the wardrobe**

Camille's outfit planner lets people photograph their clothes, and Claude suggests combinations. When a user donates a jacket and removes it from the app, Camille wants her cleanup job to remove the picture on the Claude side too. She embeds photos as base64 and cannot find anything to call.

Images uploaded to Claude cannot be deleted by the user, with one exception: images uploaded with the Files API can be deleted there. Anthropic's data retention terms for the API say how long images are kept, and Anthropic does not use uploaded images to train models.

Camille switches to the Files API. Each photo is uploaded once, referenced in `image` content blocks by its `file_id`, and deleted through the Files API when the garment goes. This route is unavailable on Amazon Bedrock and Claude Models on Google Cloud (Google managed), which accept only base64-encoded sources.